**Pre-Merge Checklist: Changing Models on an Advisor Tool Call in Go**

Use this list whenever a change touches either model name in a Claude API request that includes the advisor tool, which is in beta. Such a request names two models. The *executor* is the top-level `Model` on the request. The *advisor* is the `Model` set inside the tool definition.

The reference call in the Anthropic Go SDK:

```go
response, err := client.Beta.Messages.New(ctx, anthropic.BetaMessageNewParams{
    Model:     "claude-sonnet-5-6", // executor
    MaxTokens: 4096,
    Tools: []anthropic.BetaToolUnionParam{
        {OfAdvisorTool20260301: &anthropic.BetaAdvisorTool20260301Param{
            Model: "claude-opus-5-6", // advisor
        }},
    },
    Messages: []anthropic.BetaMessageParam{ /* ... */ },
    Betas:    []anthropic.AnthropicBeta{anthropic.AnthropicBetaAdvisorTool2026_03_01},
})
```

1. **The edit landed on the intended `Model` field.** Both fields share a name. The outer one, next to `MaxTokens`, sets the executor; the one nested in `BetaAdvisorTool20260301Param` sets the advisor.
2. **The pair still satisfies advisor >= executor.** The API answers an invalid pair with a 400. Raising the executor is as much a change to the pair as lowering the advisor, so review both names together even when the diff shows only one.
3. **The result has been compared with the reference pairing.** The SDK example uses `claude-sonnet-5-6` as executor and `claude-opus-5-6` as advisor. Check any other combination against the same rule before merging.
4. **The tool is still the right union variant.** It belongs in `Tools` as an `anthropic.BetaToolUnionParam` whose `OfAdvisorTool20260301` field holds the param pointer.
5. **The beta constant survived the refactor.** `Betas` should contain `anthropic.AnthropicBetaAdvisorTool2026_03_01`, which enables the tool for the request.
6. **The call still uses the beta namespace.** It goes through `client.Beta.Messages.New` with `anthropic.BetaMessageNewParams` and `anthropic.BetaMessageParam` messages.
7. **The returned `err` is handled.** A 400 from a mismatched pair has to surface somewhere that a person will see it.